**Q: I'm starting at a law school clinic that uses the legal-clinic plugin. What happens in the last part of the student onboarding?**

In the legal-clinic plugin from Anthropic's claude-for-legal repository, `/ramp` is the skill that onboards students each semester, and its fourth and final part is a 2-minute segment on verification habits. It covers five items: treating every output as a starting point, verifying citations, checking jurisdiction-specific details, handling uncertainty flags, and a reminder of how supervision works in your clinic. Part 4 comes after the clinic overview, the tour of commands and the practice exercises, and a short closing follows it. You start the walkthrough with:

```
/legal-clinic:ramp
```